Wrong prices are appearing on a bakery franchise's digital menu boards, written by an agent that runs on a timer. The developer halts the current run, and at the next scheduled time a fresh run repeats the mistake. He wants the timer off while still being able to try a fix by hand.

A scheduled agent on Claude Managed Agents (beta) takes two actions to stop. Sending `user.interrupt` by itself handles the session that is running. Pausing the deployment prevents new scheduled runs from starting. Both are needed, since pausing leaves already running sessions alone.

Pausing suits his plan because a paused deployment still allows manual runs, so he can trigger one to test the fix. Archiving the deployment is the permanent choice: it ends the schedule for good and fits only if the franchise is finished with this job.